A cloud administrator at a translation agency keeps trying to change the location setting on her workspace so the model runs in a region she picks. The value says `global` and can't be edited, and she suspects a missing permission.

Permissions aren't the cause. Her agency runs Claude Desktop on third-party (3P), the mode that sends inference to a provider the organization configures, on Claude Models on Google Cloud (Anthropic managed). With that provider, every workspace uses `global` as its default inference geography, and the setting is read-only.

To select a region for inference, she should use Google Cloud's Agent Platform as the provider instead. There, requests go directly from each user's machine to the regional endpoint she configures. Google Cloud's Agent Platform offers Claude models in the EU, UK, and Asia/Pacific regions, and the provider's model-availability documentation has the current list.